For a repository that already exists on Codacy Cloud, configuration can be tuned in the cloud itself with no local analysis involved. The work includes importing the config currently in place, proposing tools and patterns that give higher signal, and running a reanalysis. Claude Code does this through a skill in the Codacy plugin named `configure-codacy-cloud`.